**Q: I duplicated one of the folders inside `~/.claude/projects` as a backup before experimenting. Now `claude --resume <session-id>` says no conversation was found, even though the transcript is clearly there. Twice, in fact!**

Having it twice is the cause. Copying a project directory under `~/.claude/projects` leaves two transcripts that carry the same session ID. Claude Code doesn't arbitrarily pick one copy to resume, so it reports `No conversation found with session ID: <session-id>` and exits with code 1.

This is the same message you see for a mistyped ID, a transcript deleted after the retention period, or a session from another machine. It can therefore appear while the transcript still exists on disk.